When a customer reports a wrong answer from an AI feature, a quality lead wants to know which step caused it. Rocket Money designed Rowan, its Claude-based financial assistant, so that this question has an answer. Aaron Dignan, VP of Product & AI, told Anthropic that the more common practice is to use a simple harness (the scaffolding around the model), give the orchestrator a bunch of tools, and cross your fingers. He rejected that for Rocket Money: "But we're in finance. Our accuracy needs to be 100%." The team built a blueprint and a harness that he called a little unusual. The payoff, in his account, is that when they don't get what they want, they can trace exactly where it went wrong, down to a specific classifier or a specific call, and fix it for everyone.